Results from the claude-cookbooks classification evaluation by Anthropic can be seen in several places. Once the run finishes, per-row results for the dataset appear in the terminal, and analysis continues in the notebook `guide.ipynb`. An output file, available in many formats and saved to the path set in `promptfooconfig.yaml`, is another option, and so is a web UI. The terminal output, file and web UI all come from Promptfoo, the tool that runs the evaluation.